`configs` is an object, not an array, and that difference matters when migrating an allowlist in Claude's MCP connector, the beta Messages API feature for remote Model Context Protocol (MCP) servers. Each key is a tool name with the value `{"enabled": true}`. It forms an allowlist together with `default_config.enabled: false` in the same MCPToolset (`mcp_toolset` object):

```json
{
  "type": "mcp_toolset",
  "mcp_server_name": "example-mcp",
  "default_config": {"enabled": false},
  "configs": {
    "example_tool_1": {"enabled": true},
    "example_tool_2": {"enabled": true}
  }
}
```

The deprecated `mcp-client-2025-04-04` version wrote the same selection as `"allowed_tools": ["example_tool_1", "example_tool_2"]` inside `tool_configuration`.